`CLAUDE_CODE_DISABLE_1M_CONTEXT`, when set to `1`, turns off support for the 1M context window in Claude Code. It has two effects. The `[1m]` model variants no longer appear in the model picker, and any model that runs with the 1M window by default is held to a 200K window. The variable is useful for enterprise environments with compliance requirements.

```bash
export CLAUDE_CODE_DISABLE_1M_CONTEXT=1
claude
```